`google-business-profile` and `local-business-insights` are two skills in the Windsor.ai for Local Business plugin for Claude. The `google-business-profile` skill covers location views, clicks, calls, direction requests, search keywords, reviews and ratings, local posts and photos. The `local-business-insights` skill reports on local businesses and multi-location brands, and its figures include bookings and food orders per location.